**Troubleshooting: Missing Features or Lost Access in Claude for Education**

These entries apply to Claude for Education accounts, which are provided through a university's partnership with Anthropic.

**Symptom: A Claude service or feature is not available in my account.**

Possible cause: your university has limited it. In Claude for Education, your organization chooses which Claude services and features you can access, and it is free to restrict certain functionality.

What to do: ask your university's administrator whether the feature is among those that the university makes accessible.

**Symptom: I can no longer use my Claude for Education account.**

Possible cause: your access was removed. Your university's organization designates a Primary Owner to manage accounts, and the Primary Owner is able to remove a user's access to the Claude for Education account if necessary.

What to do: contact your university's administrator or administrators and ask about the status of your account.

**Symptom: A feature works, but I am unsure whether I should use it for a given task.**

Possible cause: the answer may be a matter of university policy. Your university may have its own internal policies on how Claude for Education is used.

What to do: refer to your university's policies for guidance.

**Symptom: My question is not listed here.**

What to do: Anthropic encourages Claude for Education users to bring any question about their plan account to their university's administrator or administrators.